**`inferenceBedrockBaseUrl` is required for identity provider sign-in**

`inferenceBedrockBaseUrl` must point to the organization's proxy when Claude Desktop on 3P (2.7032.0 or later) uses identity provider sign-in for Amazon Bedrock. The key can't be left out with this approach, because Amazon Bedrock endpoints reject identity-provider tokens, and that includes VPC endpoints. An organization that has no proxy should use in-app AWS sign-in, in which users authenticate through AWS IAM Identity Center inside the app.